A recording studio's booking assistant gets its calendar actions from a vendor's server, and the vendor adds or renames actions on its own schedule. The studio's developer never edits chat history, so she assumes that Claude Opus 5.6's append-only rule can't touch her.

It can. The assistant uses the MCP connector, so its tools come from an MCP server. On Claude Opus 5.6, sending a thinking block back triggers the prefix check, in which the API confirms that the `system` prompt, `tools`, and messages before the block haven't changed. Without a pinned list, a change to the server's tools can fail that check, and by default the request returns a "bound to a different conversation" 400 error.

The remedy is to pin the MCP tool list, a beta feature. Test it on Claude Opus 5.6, because a prefix check test on Claude Opus 5.5 doesn't cover MCP tool lists.